"Building effective AI agents" is an Anthropic guide that examines a spectrum of AI agent implementations. At one end are single-agent systems that handle focused tasks, and at the other are multi-agent architectures that tackle complex, multi-domain challenges. The guide also presents real-world use cases across industries, explores architectural patterns and their trade-offs, and establishes frameworks for making informed implementation decisions.